**`/doctor prompt-audit`**

`prompt-audit` is a subcommand of Claude Code's `/doctor` skill that audits your instructions rather than your setup. Run it at the Claude Code prompt:

```text
/doctor prompt-audit
```

Claude then checks your `CLAUDE.md` files, skills and other configuration for outdated or conflicting instructions, and it does this instead of running the setup checkup. The subcommand requires Claude Code v2.1.283 or later.